**I think I found a bug. A `storage_bucket` update in the Claude Compliance API shows the same previous and current value. Shouldn't those be the old and new bucket names?**

They aren't bucket names, so matching values are expected in some cases. In the `platform_google_managed_project_data_controls_updated` activity from `GET /v1/compliance/activities`, an `updates` item of type `"storage_bucket"` means the Cloud Storage bucket configured for that region changed. `previous_value` is the number of the Google Cloud project holding the old bucket, and `current_value` is the number of the project holding the new one. When both buckets sit in a single project, the two numbers are equal even though the bucket did change.